**Q: We deployed Claude Desktop with the offline installer, so I can block `downloads.claude.ai` everywhere, even with SSH remote sessions. Correct?**

Only if all your session hosts are Linux x64 or arm64. With the offline installer, devices don't need `downloads.claude.ai` for those hosts, but they still need it for other hosts, such as macOS or Windows machines.

The regular installer has a stricter rule: devices must reach the address. The host downloads the Claude Code engine from `downloads.claude.ai` when it can. When it can't, the user's device downloads the engine and uploads it to the host. A host without access to the address can therefore still get the engine, provided the device has access.